Spending 4.3 times as much per task did not buy a measurably better score in one of Anthropic's research comparisons. The $4.86 USD setting edged the $1.13 USD setting by 0.5 points, and the 95% interval, -1.2 to 2.2, includes zero. Both ran at `high` effort on the 44 DeepResearch Bench II tasks answered by all settings and graded in full. The inexpensive model was Claude Sonnet 5.5, and the costly one was a pre-release Claude Fable 5.2.